Is there a special syntax for page counts? A developer at a wind-farm cooperative assumes so and starts designing a structured spec format for requesting member handouts from Claude.

Plain sentences do the job. With pre-built Agent Skills, which give Claude expertise for creating documents, the user message in a Messages API request is an ordinary task description, and it can state the size or content wanted:

- "Write a 2-page report on the benefits of renewable energy" goes with the Word Skill, `docx`.
- "Create a presentation about renewable energy with 5 slides" goes with the PowerPoint Skill, `pptx`.
- "Create a quarterly sales tracking spreadsheet with sample data" goes with the Excel Skill, `xlsx`.

The structured parts live elsewhere in the request. Name the Skill in `container.skills`, as in `{"type": "anthropic", "skill_id": "docx", "version": "latest"}`, enable the required code execution tool in `tools`, and choose a model that supports it, such as `claude-opus-5-6`.